**Worked example: three questions to Fulfil through Claude**

Suppose an employee of an e-commerce brand that runs on Fulfil, an ERP (enterprise resource planning system), is signed in and using the Fulfil connector for Claude. The requests below come from the examples in Fulfil's marketplace listing.

**Step 1: a delayed order.** The employee asks, "Why hasn't order SO-8891 shipped?" Claude works from the brand's Fulfil records to answer.

**Step 2: stock and supply.** Next comes an inventory question about a SKU, an item identifier: "How many units of SKU-1042 are on hand in each warehouse, and how many are already allocated?" A purchasing question can follow: "Which purchase orders are past their expected delivery date?"

**Step 3: a question outside the standard reports.** The employee now wants gross margin by channel over the last four quarters. For questions that the standard reports don't answer, the connector lets Claude run SQL against the Fulfil data warehouse. This SQL access is read-only.

**What applies at every step.** All of these requests run over OAuth as the signed-in employee, because access is scoped to whoever is asking. The employee's permissions, model access and record rules carry over to each request. According to Fulfil's listing, anything this person couldn't already see or change in Fulfil is equally out of Claude's reach.